A small first draft of a design system is intentional when Claude works from files that a person has added, and it is followed by a question about stopping there or going further. Where a value is missing from the files, Claude is designed to check with the person before supplying one. Both behaviors belong to Upload brand files, one way to fill in a design system in the beta for Pro, Max, Ultra, Team and Enterprise plans, which excludes Free.